**Self-test: organizing an Agent Skill**

An Agent Skill is a directory whose `SKILL.md` file gives Claude its main instructions and links to files that are read only as needed.

**1. Sketch a Skill for BigQuery analysis across four business areas.**
Create `bigquery-skill/` with `SKILL.md` for overview and navigation, plus a `reference/` folder containing `finance.md`, `sales.md`, `product.md` and `marketing.md`. Each link in `SKILL.md` carries a brief summary of the file:

```markdown
**Product**: API usage, features, adoption → See [reference/product.md](reference/product.md)
**Marketing**: Campaigns, attribution, email → See [reference/marketing.md](reference/marketing.md)
```

**2. `finance.md` has grown to 240 lines. What should it gain?**
It should gain a table of contents at the top, such as a `## Contents` list of its sections. The threshold is more than 100 lines. The list shows Claude the file's whole scope even during a partial read, after which Claude can read everything or jump to one section.

**3. A DOCX Skill handles simple edits and tracked changes. Where does each go?**
This calls for the conditional details pattern. The basic instruction, to modify the XML directly for simple edits, belongs in `SKILL.md`. Tracked changes are linked out to `REDLINING.md` and OOXML details to `OOXML.md`, which Claude reads only when the user needs those features.

**4. True or false: checklist workflows are useful only in Skills that run scripts.**
False. A checklist workflow, a list of steps that Claude ticks off as it goes, suits any complex, multistep process. A code-free research synthesis workflow reads all source documents, identifies key themes, cross-references claims, creates a structured summary and verifies citations. Incomplete citations send it back to cross-referencing.